**Q: Is "Claude Code on the web" the same thing as Claude Code cloud sessions? I keep seeing both names.**

Yes, they are the same feature. Claude Code cloud sessions is the current name, and Claude Code on the web is what Anthropic called it before. Anthropic announced in the Claude changelog that the feature had finished its research preview and become generally available. A cloud session is a Claude Code session that runs on Anthropic-managed cloud infrastructure. If you find a mention of Claude Code on the web, it uses the former name of what is now generally available as Claude Code cloud sessions.